A hobbyist has one evening to prototype a command-line helper that lets Claude inspect and adjust 3D-printer settings files, and wants the smallest request that works. The Claude API's text editor tool fits. Its schema is defined by Anthropic, so the entry in `tools` needs just two fields, `type` and `name`. With the Python SDK:

```python
client = anthropic.Anthropic()

response = client.messages.create(
    model="claude-opus-5-6",
    max_tokens=1024,
    tools=[{"type": "text_editor_20250728", "name": "str_replace_based_edit_tool"}],
    messages=[
        {
            "role": "user",
            "content": "Please check printer.cfg for a typo and fix it.",
        }
    ],
)

print(response)
```

The `type`, `text_editor_20250728`, is the tool version, and the `name` is `str_replace_based_edit_tool`. An optional third field, `max_characters`, controls truncation when viewing large files and is compatible only with `text_editor_20250728` and later versions. The helper still has to run the file commands that Claude requests.